**Q: My agent produces HTML emails, but it never sees how they look once rendered. Is there anything I can do about that?**

Show it a picture of the result. Anthropic's article "Building agents with the Claude Agent SDK" (September 29, 2025) says visual feedback, in the form of screenshots or renders, can be helpful when an agent handles visual tasks like UI generation or testing.

The article's example matches this case. When sending an email with HTML formatting, you could screenshot the generated email and provide the image back to the model for visual verification and iterative refinement. The model would then check whether the visual output matches what was requested.